**Q: Our analyst already wrote a PDD for the automation we want. Which part of the Automation Anywhere Code plugin would turn that into something real, and where does the result end up?**

A: That is the job of the plugin's `build` skill. As the Claude marketplace listing describes it, `build` creates Automation Anywhere solutions from either a design document (PDD or SDD) or a plain-language description, so your analyst's PDD is a supported input. The skill builds directly in Control Room, using the Control Room API. The solution takes the form of a Process, with parts such as a start form, steps and approvals. The plugin's separate `onboarding` skill is what connects `build` to a real Control Room tenant.